**Q: We could only afford to run our Claude API latency comparison once. Do I throw the result away?**

Keep it, and label it honestly. A result from one run is indicative, and the write-up should say that in plain words. Seeing the noise takes repeats (the gap between two runs of the unchanged setup), so a single run leaves you unable to show how much of the difference is ordinary variation.

State the counts next to the figures too. Every before-and-after comparison says how many tasks and how many runs stand behind it, for example "40 tasks, 1 run, indicative". That holds for well-repeated tests as much as for yours, since readers need the counts to judge how far to trust the seconds.